A logistics startup runs a dispatch assistant and wants to operate its agents on a server that the team administers. The lead engineer opens the documentation for self-hosted Claude Managed Agents, sees only a notice about access, and looks for a sign-up button.

Self-hosted Claude Managed Agents is available by request. The engineer has two routes. If nobody at the company has access yet, the engineer contacts the company's Anthropic account team and asks for it. If the engineer already belongs to a Claude Console organization that was granted access, the fix is shorter: sign in at https://platform.claude.com, switch to that organization, and reload the documentation page. An engineer who belongs to several organizations should check which one is selected, since access is tied to the organization.